**The `… N more` row**

`… N more` is the row in Claude Code's agent view that completed sessions fold into when they don't fit on screen. The `Completed` group fills the vertical space left after the live groups. On a short terminal, the header compacts to a single summary line so sessions that are working or need input stay visible. Agent view is the research-preview list of background sessions opened with `claude agents`.